**Q: I configured `sensitivityLabels` on our local Microsoft 365 entry, so I figure our remote Microsoft 365 connector inherits the same blocks. Correct?**

It doesn't inherit them. The `sensitivityLabels` list of blocked Microsoft Purview labels on Claude Desktop's local Microsoft 365 connector doesn't apply to the remote Microsoft 365 connector. A list covers only its own entry.

The remote connector gets its blocked labels from a different place. If a Claude Enterprise organization has connected your tenant, a remote connector entry follows the labels that this organization blocks. The Claude support article "Block files and email from Claude by sensitivity label" (https://support.claude.com/en/articles/18549037) covers that case.